An app moving from the OpenAI Agents SDK to the Claude Agent SDK in Python keeps its validation of user messages and final answers, but the validation moves. It is no longer registered on an `Agent` object, and failure no longer raises a tripwire exception. To reject a message, test it before opening `ClaudeSDKClient` and return early. To reject an answer, let the loop finish, test `ResultMessage.result`, and override it with your own text. Both tests are ordinary functions called from your run function, taking the place of `@input_guardrail` and `@output_guardrail`.